Triage Assist is the prioritization agent in Checkmarx, an application security platform, and Claude powers its reasoning. As described in Checkmarx's Claude Marketplace listing, it ranks every finding by real-world risk in the customer's own environment. The result is that the team works through a prioritized list of attackable vulnerabilities.